A developer making a permit-application helper for building contractors has notes on reading PDFs, a guide to completing forms, detailed API reference pages and one utility script. He wants a sensible folder layout so Claude can find each piece.

An Agent Skill on Claude Platform is exactly such a directory. A custom Skill called `pdf-processing` shows the pattern:

```text
pdf-processing/
  SKILL.md
  FORMS.md
  REFERENCE.md
  scripts/
    fill_form.py
```

`SKILL.md` carries the main instructions. `FORMS.md` is the form-filling guide, `REFERENCE.md` is the detailed API reference, and the `scripts/` folder holds the utility script `fill_form.py`.

He can map his material onto the same shape: general notes in the main file, the forms guide and API pages beside it, and the script in its folder. Claude reads `SKILL.md` when the Skill triggers and reaches the other files only when they are referenced.